Prompt caching and cache diagnostics go together in the Claude API. Prompt caching is the feature that uses `cache_control`, and its usage is described at `https://platform.claude.com/docs/en/build-with-claude/prompt-caching.md`. Cache diagnostics is its troubleshooting companion, used to find out why a request missed the prompt cache. Its page, `https://platform.claude.com/docs/en/build-with-claude/cache-diagnostics.md`, explains how, and covers any beta header that the feature needs.